Typing `/claude-api managed-agents-secure` into Claude Code, with an agent's ID after it, audits that agent against the guide "Secure your Managed Agents deployment". The agent is one that runs on Claude Managed Agents (beta), Anthropic's hosted surface for stateful agents. Leaving the ID off is allowed, and the skill then asks for it:

```text
/claude-api managed-agents-secure
```

This subcommand is part of the `claude-api` skill that comes bundled with Claude Code. It requires a current Claude Code version, and `claude update` performs the upgrade.